Propper is a plugin listed in the Claude marketplace for working with agreements that need an e-signature (an electronic signature). Its listing describes the plugin as a way to "Create, send, and track agreements for e-signature". Four activities make up that work: generating documents from templates, placing signature fields in them, routing them for signing, and monitoring their status. The listing is at claude.com/marketplace/plugins/propper.